All the Claude API configuration for a pharmacy-restocking tool sits in one folder called `config/`, and Ibrahim can no longer tell at a glance which file describes what.

`ant apply` (CLI 1.30.0 or later), the command that syncs Claude API resources with files, works with one directory per resource kind:

```text
agents/
environments/
memory_stores/
deployments/
vaults/          (CLI 1.34.0 or later)
skills/          (by convention)
```

Once Ibrahim has sorted his files into these directories, he can choose the scope of each run. Naming a file applies that file, and a dot applies the whole directory:

```bash
ant apply agents/summarizer.md
ant apply .
```

After `ant apply .`, the lockfile `claude-lock.json`, which records the ID of each created resource, has an entry for every file in the project.